`spy remove` has not shipped in the QuickDesign CLI, and until it does, a misadded entry in the Spy Brands ad library needs manual cleanup. The brand UUID comes from the earlier `spy add` output and goes into this SQL, which is run in Supabase Studio's SQL Editor:

```sql
DELETE FROM spy_brand_ads WHERE brand_id = '<uuid>'; DELETE FROM spy_brands WHERE id = '<uuid>';
```

The QuickDesign skill has Claude send the statements to the user to run, because the project's CLAUDE.md forbids agents from touching the live database.